# Briefing: Who Posts Claude's Comments in Claude Code Action

**Subject.** Claude Code Action (`anthropics/claude-code-action`) lets Claude respond on GitHub pull requests and issues. This briefing covers how many comments it writes, which name appears on them, and one feature that depends on that name.

**One comment holds every response.** The action configures Claude to keep updating a single comment instead of creating new ones. The purpose is to avoid cluttering the PR or issue discussion. Anyone following the task finds progress updates and the final results in the same place, with checkboxes showing task progress.

**The author name follows the authentication.** With the action's built-in authentication, comments are posted as claude[bot]. If the workflow provides a `github_token`, the action authenticates with that token instead, and comments appear under a different username.

**Sticky comments depend on that name.** The `use_sticky_comment` feature works only with claude[bot] authentication. Sticky comments expect the claude[bot] username, so with a custom `github_token` they won't update properly.

**What to do.** A team that wants comments from claude[bot] should remove `github_token` from the workflow file, unless it is using a custom GitHub App. A team that does supply its own `github_token` should expect two effects: comments under a different username, and sticky comments that do not update properly.